**We set a tight budget as a kill switch for runaway workflows. Does reaching it terminate them?**

It works more like a pause button. When a Claude Managed Agents (beta) session reaches its budget, every open dynamic workflow run pauses and remains open. Each run that wasn't already idle gets a `workflow_run.status_idle` event; none of them is ended by the budget.

A paused run isn't guaranteed to wait forever, though. Runs have a lifetime (24 hours by default, and the agent can set a shorter one), and the pause might not stop it from passing. A run left paused long enough can end with `timeout_error`. Decide promptly whether to raise or remove the budget so the work resumes.